Before florists start looking up supplier prices through Claude, a flower delivery company's developer lists every intermediary and what it sees. One entry is unclear: the delivery network that sits in front of Anthropic.

With an MCP tunnel in Claude Enterprise, Anthropic's content delivery network (CDN) appears on two hops, with different visibility on each.

**Member's app to Anthropic.** Tool arguments and results travel through the CDN like any other Claude request or response, and the CDN can read them. It can also read a credential that you send to Anthropic, such as a token for your MCP server or an OAuth client secret.

**Anthropic to your proxy.** A TLS session encrypts this hop, so a CDN that only forwards or logs it can't read the requests or their credentials there. A compromised CDN is a separate threat that the TLS session doesn't stop.